Tomás handles customer support for a pet food delivery service. In one morning, a customer asks for a price break on her recurring order, another wants a different variety of one product, and a third wants to stop deliveries entirely. He wants to know whether the Subbly plugin in the Claude marketplace has tools for requests like these.

It does. Subbly is an ecommerce platform, and its plugin lists these subscription tools among others:

```
apply_subscription_discount
apply_subscription_item_discount
cancel_subscription
change_subscription_item_plan
change_subscription_item_variant
change_subscription_plans
```

Going by the names, two tools concern discounts, one for a subscription and one for an item within it. Three concern changes: an item's plan, an item's variant (one version of a product), or the subscription's plans. The remaining one, `cancel_subscription`, matches the customer who wants to stop, while `change_subscription_item_variant` matches the variety swap.